**When Claude apps gateway has to use EC2 instance credentials**

Some AWS deployments of Claude apps gateway can't use an ECS task role or EKS IRSA (an IAM role bound to a Kubernetes service account), although those remain the better options. The gateway then takes its Amazon Bedrock credentials from instance metadata, and the default IMDSv2 hop limit of 1 keeps them from the container, so requests return 502 with `Could not load credentials from any providers` in the log. The fallback, which carries tradeoffs, is to set the hop limit to 2 on the instance with `aws ec2 modify-instance-metadata-options --instance-id <id> --http-put-response-hop-limit 2`.